**I paste Claude's answers straight into a UI card, and lead-ins like "Based on the text..." look silly there. An old tutorial said to write the lead-in myself as the assistant. Still good advice?**

It's outdated for newer models. That technique is prefill, for example supplying `Here is the requested summary:\n` for Claude to continue. On the last assistant turn, Claude 4.6 and later models and Claude Mythos Preview reject it with a 400 error.

Put a direct instruction in the system prompt instead:

```text
Respond directly without preamble. Do not start with phrases like 'Here is...',
'Based on...', etc.
```

Three alternatives also work: have Claude write its output inside XML tags, use structured outputs, or use tool calling. Should an occasional preamble still slip through, strip it in post-processing before the text reaches your card.